**Design note: a prompt-release step that reports Managed Agents version history (Java SDK)**

Our team rewrites the system prompt of its coding agent every few weeks, and each release log should say which version went out and what came before it. Claude Managed Agents supports this directly, because nothing is edited in place: the agent object is fixed per version, and any update that changes the agent adds another version.

The release step has two parts, both under `client.beta().agents()`, the Java SDK's beta namespace for agents.

First comes the update. `update` takes the agent's ID as its first argument. Its second argument is an `AgentUpdateParams` (package `com.anthropic.models.beta.agents`) built from the version the agent currently has and whichever fields are changing, here only `system`. The call hands back the updated agent, and the new version is read from that return value with `version()`.

Second comes the history. `versions().list` takes the same ID, and `autoPager()` lets a `for` loop walk over all versions. Every entry offers `version()` and `updatedAt()`, which are enough for one log line each.

```java
import com.anthropic.models.beta.agents.AgentUpdateParams;

var updatedAgent = client.beta().agents().update(agent.id(), AgentUpdateParams.builder()
    .version(agent.version())
    .system("You are a helpful coding agent. Always write tests.")
    .build());
System.out.println("New version: " + updatedAgent.version());

for (var version : client.beta().agents().versions().list(agent.id()).autoPager()) {
    System.out.println("Version " + version.version() + ": " + version.updatedAt());
}
```

One convention follows for later code in the step. The variable `agent` describes the version that existed before the change, so anything that reports the released version reads `updatedAgent.version()`.